A junior lawyer on the buyer's side is asked when the seller's promises about the business expire, and she is tempted to put one date on the calendar for all of them.

A single date would probably be wrong. According to the integration-management skill in the corporate-legal plugin of Anthropic's claude-for-legal repository, general, fundamental and tax representations typically have different survival periods, meaning the time each set of reps and warranties lasts after closing. When the skill initializes a post-closing tracker from a purchase agreement with `--init`, it instructs Claude to pull the specific survival periods from that agreement, take each one the agreement defines, and record them separately. The instruction ends with a direct warning: "Do not assume a default." The dates in her tracker therefore come from the text of her own deal's agreement, one per category it defines.